**Q: I've written plenty of Claude Code slash commands and my rule is to put `allowed-tools` on every single one. That's best practice, isn't it?**

Not according to the frontmatter reference in Anthropic's plugin-dev plugin. `allowed-tools` restricts or specifies the tools a command can use, and by default a command inherits the conversation's permissions. The reference advises specifying the field only when it differs from those permissions.

Its other three best practices apply once you do set it. Be as restrictive as possible. Use a command filter for Bash, such as `git:*` rather than `*`. Document why the specific tools are needed. A command that needs only git and file reading would use:

```yaml
allowed-tools: Bash(git:*), Read
```